**Earliest Claude Code version that supports usage analytics**

Appearing in an organization's Claude Code usage analytics depends on running a version of Claude Code that supports the feature. These analytics track productivity metrics and adoption patterns for Team plans, Enterprise plans and Claude Console organizations, and they are not available on individual Pro, Max or Ultra plans at this time. Support began with Claude Code version 2.0.28. A user who isn't showing up in the reports should update to the latest version, running `claude update` to do it manually if needed.